**Q: Does everyone on my team have to upload our logo and brand files to Claude Design? We also have two brands, which seems like a problem.**

Individual uploads aren't needed. After a designer has set up your organization's design system in Claude Design (the setup that keeps projects true to your brand, typography, color palette, and component patterns), every project created inside that organization uses it automatically. Your teammates can simply begin creating.

Having two brands is fine as well. An organization is not limited to one design system in Claude Design; it can keep several, which suits companies with different brands or with sub-teams that need their own look.